After an acquisition, a software company has three Claude organizations linked under one parent. The platform team's catalog service shows add-ons from headquarters only, and the subsidiaries never appear.

The service's key explains it. In the Plugins API for Claude Enterprise organizations, a key with `read:plugins` or `write:plugins` reads and writes only the organization in which it was created. Reading across the company takes a `read:org_audit` or `read:compliance_org_data` key created for all linked organizations. Such a key can read any linked organization that has access to the Plugins API; `read:compliance_org_data` grants those reads while the Compliance API is on.

The team obtains that key and calls `GET /v1/organizations/plugins` once per subsidiary, passing each ID in the `organization_id` query parameter. Both scopes exclude writes, so publishing into a subsidiary still takes a `write:plugins` key created in that subsidiary.